A spreadsheet at a pet-grooming franchise forecasts token use for a back-office agent that runs shell scripts. Its overhead cell says 325, copied from a colleague's project on a newer model, but this agent runs on `claude-opus-4-6`.

The cell is too high. The agent uses the Claude bash tool, and the tool's definition adds a number of input tokens that depends on the model. For Claude 4.6 and earlier models, including `claude-opus-4-6`, the figure is 244 tokens per request. The 325 figure belongs to Claude 4.7 and later models and Claude Mythos Preview, 81 tokens more.

Changing the cell to 244 fixes only that row. The forecast also needs a line for the per-model tool use system prompt, which applies whenever any tool is present and is added on top of the bash tool definition.